The "Custom" role in Claude Enterprise is the member role that makes custom role capabilities take effect. Custom roles are permission sets that an organization defines and assigns to groups, and they apply only to members whose role is set to "Custom." A member with the User, Admin, or Owner role gets permissions directly from that role, so custom roles don't determine what that member can do.